# Anti-patterns in code that consumes thinking titles

Setting `thinking.display` to `"titles"` on a streamed Claude Messages API request, with the beta `thinking-display-titles-2026-12-01`, yields thinking titles: short lines naming what Claude is working on. The habits below rest on assumptions that the feature doesn't support.

**The keyword router.** Code reads each title and switches the interface when it spots a word like "testing". Titles aren't meant to be parsed: their phrasing, their count and even their language can change.

**The empty wait.** The screen stays blank until the first title appears. A thinking block may hold several titles or none, so the app needs an indicator of its own that runs until a title shows up.

**The impatient watchdog.** A timer cancels the request when titles stop coming. Reasoning can continue after the last title, so silence is no sign of a stall. An estimated token count added to the same stream gives the user continued evidence of progress.

**The tidy history.** Before the next request, the app rewrites thinking blocks to strip their titles as interface clutter. A block holding titles is an ordinary `thinking` block and goes back to the API unchanged, under the usual rules for returning thinking blocks.

**The two-for-one request.** A developer expects titles for the status bar and a summary for an expandable panel from one call. Titles replace the summary in each thinking block, so a request gets only one of them. Use a thinking summary to show reasoning, or progress updates to show only the notes between tool calls.

**The discount forecast.** A budget assumes that short titles mean cheap thinking. Billing covers the full thinking tokens.